**Approval mode in Claude for Small Business**

Approval mode is the state in which every workflow of the Claude for Small Business plugin begins. In this mode Claude drafts and stages the work, but nothing sends, posts, or pays until the owner says so. The owner therefore approves every step that touches money or customers. Once the owner trusts a particular workflow, they can let it run on its own schedule.